**How do I rename our team in Claude?**

*We rebranded last month and our Claude Team plan still shows the old company name. Where do I fix that?*

If you hold the Owner role, you can change it yourself. Owners on a Claude Team or Enterprise plan update the team name from the organization's settings:

1. Go to Organization settings > Organization.
2. Find the current team name and click "Update" beneath it.
3. Type the new name.
4. Click "Save."

Renaming the team is an Owner action, so if you have a different role, ask one of your organization's Owners to follow these steps.